How does a team on Claude Models on Google Cloud (Anthropic managed) stop Anthropic's reviewers from examining what automated safety monitoring finds? The answer is the same as for a team on Claude Platform on AWS: on these two platforms, Anthropic Human Review can be switched off in only one way, by using Enterprise Frontier Safeguards, the offering under which an organization does its own review.